Withdrawing an invite, changing a member's role or removing someone from a Claude Enterprise (claude.ai) organization means a `POST` or `DELETE` to the Admin API's member or invite endpoints, and the Enterprise Admin API key needs `write:members` for that. A job that only lists members, checks invites or reads custom roles makes `GET` calls, which the `read:members` scope covers.